`Not logged in` was what later Claude Code commands reported, in versions before v2.1.318, after a login save went wrong on a full network filesystem. When Claude Code saved its login file while that filesystem had no room, it could replace a stored login that was still valid with an empty file. The remedy for a full network filesystem is to delete unneeded files on it and then run `/login` in Claude Code or `claude auth login` in the shell.